**New hires and departures handled from IT's own tools**

A university's IT manager processes dozens of arrivals and departures each term. His team already records who joins and who leaves in its own systems, and he would like access to Claude to follow from those records.

The Admin API's user management beta for Claude Enterprise is aimed at this audience: the Claude changelog entry of July 14, 2026 lists it for IT and admins. With it, IT can onboard and offboard people from its own systems.

For an arrival, the team's system can send an invite through the Admin API and manage which groups the person belongs to. For a departure, it can find the member by email address and remove them. The capability is in beta for every Claude Enterprise organization, and the group requests need the `anthropic-beta: ce-user-management-2026-07-13` header.